Eight problems came up when a reference implementation was run against NVIDIA OpenShell. Two concern audit events: no OCSF JSON under the docker driver, and text-only OCSF events in the log stream. Three concern policy: an advisor guide missing from the workload, drafts holding both `port` and `ports`, and denials that refuse the connection instead of returning the documented 403. Three concern the gateway: `config preflight` accepting a docker-driver TLS config that cannot start, a crash loop leaving a container that blocks the next start, and Docker Desktop's undocumented need for the VM's host network, a macOS setup trap. All are numbered in openshell-policy's `ISSUES.md` in anthropics/claude-quickstarts.